# The life of an Amazon S3 bucket under EFS, in five stages

On Claude Platform, a bucket used for Enterprise Frontier Safeguards (EFS, currently in beta) passes through a sequence of stages. This passage follows an Amazon S3 bucket, although Claude Platform also supports Google Cloud Storage.

**Scoping.** Before building anything, the customer decides what the bucket will hold. Sealed Safety Data (prompts, responses, and model reasoning encrypted in Anthropic's format) has to go there. Sending Transcripts, the readable copies of prompts and responses, and Safety Cases, which the customer's team reviews, is optional on Claude Platform.

**Building.** Three things are created in the customer's cloud account. The bucket stores the data, an encryption key encrypts the bucket, and roles give Anthropic access to it.

**Connecting.** Only after those resources exist does the customer turn to the Claude Console and connect them.

**Operating.** While the bucket is in service, the account's logs in AWS CloudTrail gain a record every time Anthropic assumes one of the roles. Charges also accumulate, and they come from the cloud provider: storage, reads, writes, key operations, and any network transfer that applies. Anthropic adds no fee for customer-owned storage.

**Retiring.** The customer can end Anthropic's access. The steps under "Stop using your bucket" must be followed in order. The warning at this stage concerns Sealed Safety Data, since requests in the affected workspace may be refused from the removal until access is restored.